**Cleaning up a pre-warmed subprocess**

A TypeScript Agent SDK application may pre-warm a subprocess with `startup()` and then find that no prompt needs sending. There are two ways to clean up. For automatic cleanup, declare the handle with `await using`, which works because the handle implements `AsyncDisposable`. For a manual shutdown that sends no prompt, call `close()` on the handle, a `WarmQuery`.

```typescript
async function maybeRun(warm: WarmQuery, prompt?: string) {
  await using handle = warm;
  if (!prompt) return;
  for await (const message of handle.query(prompt)) {
    console.log(message);
  }
}
```